The `/build-dashboard` command in the data plugin of Anthropic's knowledge-work-plugins repository produces dashboards that are fully self-contained HTML files. Sharing one with anyone is a matter of sending the file. Each dashboard is a point-in-time snapshot, however, so for real-time dashboards the skill suggests considering a connection to a BI (business intelligence) tool instead.